**`retry-after` as the first source of retry delay in the Anthropic Java SDK**

`retry-after` determines the wait between attempts when the Anthropic Java SDK retries a Claude API request and the response includes that header. The SDK pauses for as long as the header says. Otherwise it uses a short exponential backoff, meaning a brief delay that grows from one attempt to the next. By default this applies to up to two retries.